**Permitting or blocking fetches by domain**

Control over which domains the Claude API web fetch tool reaches lives in the tool definition sent to the beta Messages endpoint (`POST /v1/messages`). On version `web_fetch_20250910`, domains that fetching should be blocked from go into the `blocked_domains` array. Domains that fetching should be permitted from go into the `allowed_domains` array. The example blocks a single domain.

```json
{"type": "web_fetch_20250910", "name": "web_fetch", "blocked_domains": ["example.org"]}
```